**Update Bundle Repositories overwrites; it doesn't append**

Update Bundle Repositories accepts the write access list, the read-only list, or both. Whichever list is in the body replaces the Bundle's stored list, with order, letter case, and repeats ignored, and any entry missing from it is removed, including one that a person added in claude.ai. A list that isn't in the body stays as it is. Clients that maintain their own copy should read the current list and merge in the entries to keep before sending. The request belongs to the Claude Tag API, in beta for Claude Enterprise organizations only.